CodeRabbit, one of the companies bundling Anthropic's claude-api skill, said that it reviews millions of PRs (pull requests) a week and sees how often stale API knowledge causes production issues. In CodeRabbit's account, the Claude API skill keeps Claude current as SDKs (software development kits) change, so developers building agents run into fewer review-time surprises.